**Q: I'm about to find-and-replace `managed-agents-2026-04-01` with `agent-memory-2026-07-22` across our whole Claude Managed Agents client now that we use memory. Any reason not to?**

Yes: a global replace would also change your session calls. Session endpoints use the `managed-agents-2026-04-01` beta header, not `agent-memory-2026-07-22`. That includes attaching a memory store (the beta feature that persists an agent's text documents across sessions) to a session, even though memory is involved.

Limit the replacement to memory store calls, and never send both headers on one of those, because the pair returns a `400` error. If you run on Amazon Bedrock, skip the replacement altogether, since memory store requests there also use `managed-agents-2026-04-01`.